**On our Linux server, Claude's tasks get killed the moment my SSH connection from Claude Desktop drops. Why?**

Check systemd-logind. Claude Code and Desktop's helper process can normally keep running on a remote machine after Claude Desktop disconnects. On Linux, though, when systemd-logind has `KillUserProcesses` set to `yes` and that setting applies to the user Desktop logs in as, the user's processes end as soon as the SSH connection closes, and the session's processes go with them. To let tasks continue on that machine, exempt the user from the behavior. The `KillExcludeUsers` setting is one way to do that.